**`CLAUDE.md` and repository setup in Claude Tag**

A repository's `CLAUDE.md` file is where Claude Tag (Claude in Slack) expects setup that applies to that one repository, such as installing its dependencies. Claude reads the file when it starts work in the repository. This setup stays out of the environment, the shared sandbox configuration an Owner chooses for a channel, workspace, or organization. Keeping it in `CLAUDE.md` lets the people who maintain the repository keep it current.